**Q: Does fast mode on Claude Mythos 5.2 carry a premium over Claude Fable 5.2? And how do they compare with Claude Opus 5?**

On the Claude API there's no premium: fast mode (`speed: "fast"`) for Claude Mythos 5.2 is priced the same as fast mode for Claude Fable 5.2. That price is $16 USD per million input tokens and $80 USD per million output tokens, twice Claude Fable 5.2's standard rates of $8 USD and $40 USD.

Claude Opus 5 in fast mode, which is a research preview, costs $10 USD per million input tokens and $50 USD per million output tokens. Fast mode traffic therefore costs more per token after moving from Claude Opus 5 to Claude Fable 5.2.